The Common Room prospect skill instructs Claude to settle, before any query runs, which of two object types applies: `ProspectorCompany` (companies not yet in Common Room) or `Organization` (companies already in the workspace). When a request could mean either, Claude is told to ask:

> "Are you looking for net-new companies not yet in Common Room, or filtering accounts already in your workspace?"

The skill also forbids mixing fields from the two types in a single list.